**Who can send a tool result besides your application**

Two kinds of code can supply a custom tool's answer without a person being involved. The first is an agent script with a call that can use a credential accepted for sending results, whatever the environment. The second is any code in a self-hosted sandbox that can use the worker's credential. Both can send `user.custom_tool_result`, so with async tools (script-made tool calls) in the Claude Managed Agents beta, header `managed-agents-2026-04-01`, such a result doesn't prove that anyone approved.